**Asked for 50 members of a Claude Enterprise group, received 47, and the response says there's more. Is that a bug?**

That's expected behavior in the Admin API. `GET /v1/organizations/rbac_groups/{rbac_group_id}/members` returns only people who are current members of your enterprise's organizations, and anyone else is left out of the results. A page can therefore hold fewer entries than the `limit` you sent while `has_more` is `true`.

The number of entries in `data` doesn't tell you whether you've reached the end. Keep requesting pages as long as `has_more` is `true`, and stop when it is `false`. Code that quits on the first short page can miss members. The call needs an Enterprise Admin API key with the `read:rbac_groups` scope.